**Updating your own name in a Claude account**

When your name in Claude needs to change, you make the update yourself, including as a member of a Team or Enterprise plan, where others cannot do it for you. The steps are:

1. Log in to your Claude account.
2. Open Settings > General.
3. Type your name as you want it, then click "Save changes."

The field you edit in the last step is labeled "Full name."